While working through a mock outage exercise, a trainee on-call engineer named Shreya spots login timeouts and garbage-collection warnings in the logs and wonders whether to investigate them. The sample file `known-noise.md` in Anthropic's "Ship Your First Managed Agent" workshop marks three kinds of lines in its fictional stack as noise.

The first is auth's `upstream identity-provider timeout`, which appears for a minute or two, a few times a week. idp.internal blips, the circuit breaker opens and closes, and logins recover on their own. It does not page, and the file says to ignore it unless it lasts more than five minutes. The second is `GC pause` warnings under 400ms on any service, which are normal. The third is `healthcheck OK` debug lines, described as "Volume only." Before dismissing her lines, Shreya checks the durations against those two thresholds.